Stopping a listening study and deleting an uploaded file are two actions that the Woodstitch plugin can take on a user's account. Woodstitch is the Claude marketplace plugin in which paid human listeners evaluate text-to-speech audio blind. A study is stopped with the tool named `cancel_eval`, and an uploaded file is removed with the tool named `delete_file`.